Candidates at a small design studio keep telling the founder that they answered the same question about teamwork three times in one afternoon. Meanwhile nobody asked about their technical work. The job-post-builder skill in Anthropic's small-business plugin recommends an Interview Stage Map as the second part of an interview guide. It is a simple table that shows who interviews the candidate at each stage and which competency each stage assesses. The example table uses these columns:

| Stage | Interviewer(s) | Competencies Assessed |
|---|---|---|
| Peer interview | Team member | Collaboration, working style |

The map has two purposes. It keeps interviewers from asking the same questions, and it lets them compare notes on different dimensions of the candidate. The founder would fill in one row for every stage of the studio's process.